Tools defined with `tool()` in the TypeScript Agent SDK can be served by an MCP server that lives inside the application's own process. The server needs a `name` and accepts the definitions in a `tools` array; `version`, `instructions`, `alwaysLoad` and `timeout` (SDK v0.3.248 or later) may be added. The resulting `McpSdkServerConfigWithInstance` comes from `createSdkMcpServer()`.

```typescript
import { createSdkMcpServer } from "@anthropic-ai/claude-agent-sdk";

// searchTool is a definition created with tool()
const server = createSdkMcpServer({
  name: "search-server",
  tools: [searchTool],
});
```